An operations engineer named Tomasz has been asked what must be in place before his team's note-taking bot can capture its first live Zoom meeting. He wants a short checklist of one-time preparation, separate from what happens during each call.

The Zoom plugin's guide "Retrieve Meeting Details and Subscribe to Events" (in anthropics/knowledge-work-plugins) splits its RTMS pattern, the bot-based way to receive real-time media and events, into a setup phase and a runtime phase. Setup has two steps. First, configure a webhook subscription for the `meeting.rtms_started` event; a webhook is an HTTP notification that Zoom sends to a server. Second, deploy the bot infrastructure.

The subscription matters because the runtime flow waits for `meeting.rtms_started` before it connects to the RTMS WebSocket, and that webhook carries the session ID used for the connection.